**Finding out when file checkpoints reach disk in a TypeScript Agent SDK app**

To learn that Claude Code has persisted file checkpoints to disk, watch the message stream for a `"system"` message whose subtype is `"files_persisted"`. It splits its results into two arrays: `files` pairs each `filename` with a `file_id`, while `failed` pairs each `filename` with an `error` string. A `processed_at` string comes with them. In the Claude Agent SDK for TypeScript, this message has the type name `SDKFilesPersistedEvent`.

```typescript
import { query } from "@anthropic-ai/claude-agent-sdk";

for await (const message of query({ prompt: "Hello" })) {
  if (message.type === "system" && message.subtype === "files_persisted") {
    for (const f of message.failed) console.error(f.filename, f.error);
  }
}
```